**New to this. Which skill in the Automations.app Facebook plugin writes the actual text of a post?**

That is facebook-post-copy-variants, one of the 12 Agent Skills in the Facebook Posts Skills - Automations.app plugin on the Claude marketplace. It writes native captions for organic Facebook Page posts. The listing names three qualities those captions should have: clear hooks, specific proof and a truthful call to action, meaning the part that asks the reader to do something. Keep its scope in mind before you use it. The skill is meant for organic Page posts only, so it is not for ad copy or Reels, and it writes captions without publishing them.